The ticket for "train the model" is about to be closed at a company whose app summarizes homeowners association bylaws for property buyers. One round of fine-tuning, meaning retraining Claude on a custom dataset of documents and corrected summaries, is finished. The developer plans to remove the "report a bad summary" button as part of cleanup.

That button is worth keeping. Fine-tuning Claude for legal summarization is not a one-time process. As Claude continues to generate summaries, new examples where it underperformed can be added iteratively, refining its capabilities further. Each reported bylaw summary can be corrected, stored alongside the original document, and included in a later round.

Over time this continuous feedback loop produces a model that is highly specialized for the app's summarization tasks. Each round runs through Amazon Bedrock, currently the only place that offers fine-tuning of Claude.